**Asking before terminal reads, and no tab listing**

Yuki, a freelance web developer, keeps many tabs open. She wants Claude to check with her before looking at her terminal and never to list her tabs.

The Claude Code VS Code extension (version 2.1.339 or later) handles both wishes with permission rules. An `ask` rule for a tool makes Claude ask first, and a `deny` rule turns the tool off. She puts this in `~/.claude/settings.json`:

```json
{
  "permissions": {
    "ask": ["mcp__claude-vscode__getTerminalCommands"],
    "deny": ["mcp__claude-vscode__getOpenEditors"]
  }
}
```

Claude now asks before it reads her terminal and can't list her tabs.

Her active file and selection still reach Claude separately from these two tools. To stop those, she turns off the Attach Open File setting and the Attach Selection setting (Claude Code v2.1.300 or later) in VS Code. The open file stays out unless her message includes text selected in it.